Priya inherits a half-finished Windows video app from a contractor and dreads learning a separate procedure for each feature. The Zoom plugin's guide to the Zoom Video SDK for Windows (in anthropics/knowledge-work-plugins) says that every feature follows the same pattern.

First she navigates to the helper, a singleton that she reaches from the root SDK object instead of constructing it. Then she uses it. Subscriptions add one thing: she gets the user first, then that user's canvas, the object through which the SDK renders video into a window.

```cpp
IZoomVideoSDKVideoHelper* videoHelper = sdk->getVideoHelper();
videoHelper->startVideo();

IZoomVideoSDKUser* user = sdk->getSessionInfo()->getMyself();
IZoomVideoSDKCanvas* canvas = user->GetVideoCanvas();
canvas->subscribeWithView(hwnd, aspect, resolution);
```

With that shape in mind, Priya reads each call in the contractor's code as a path to an object followed by an action on it.